Some jobs, such as a large code migration, are too long for a Claude agent to complete in one session. Each new session then has to work out where things stand, and how long that takes depends on the state artifacts the agent left behind. Design those artifacts for quick context recovery. For a concrete approach on Claude Platform, look at the memory tool's multisession pattern.